# Troubleshooting `/goal` in Claude Code

`/goal` sets a completion condition that a separate model, the evaluator, checks after each of Claude's turns. The entries below cover common surprises.

## Claude keeps pausing for approval

A goal has no effect on the permission mode. Under Manual mode, any tool call not already allowed by your settings, such as running the test suite, still produces a request for approval. Run `/goal` in auto mode when the turns should proceed unattended.

## The work looks finished but the goal continues

Check whether the evidence is in the conversation. The evaluator has no independent access: it doesn't execute commands or read files, and it sees only what Claude has surfaced. Rephrase the condition as something Claude's output can prove. A condition like "All tests in `test/auth` pass" succeeds because Claude runs the tests and their result becomes part of the transcript.

## The goal disappeared

Goals clear without your involvement for three reasons: the condition was met, the evaluator judged it impossible to satisfy, or a turn failed on an error you have to fix. Running `/goal clear` also ends one.

## You want to know how an earlier goal finished

Enter the command with nothing after it:

```text
/goal
```

When no goal is active, but a goal earlier in the same session was achieved or ended by its own stop rule (a limit written into the condition), the terminal status displays that goal's condition along with the way it ended, its duration, its turn count and its output tokens.